**Matching an editing job to a Descript component**

Finishing a raw podcast is the job of `edit-podcast-recording`, while a raw vlog or tutorial goes to `edit-talking-head-video`. Short clips from a long recording come from `create-clips`, and ads or promos come from `create-social-ad`. Written content becomes video through `article-to-video`, and one edit is repeated over many recordings by `batch-edit-recordings`. All of these are included in the Descript plugin in the Claude marketplace.